**Q: I'm new to this and only have a rough idea of what I want to invest in. Is Grasp in Claude meant for someone starting that broadly?**

According to its listing in the Claude marketplace, a broad starting point is what Grasp expects. Grasp is a connector for finding, screening and analysing private-market opportunities in Claude, and the listing says users can "Move from a broad investment thesis to final insights." An investment thesis is the general idea of what is worth investing in. The same sentence ends with "surfacing the opportunities no one else can." That phrase is the listing's own promotional claim about Grasp, and it should be read as such.